**How often am I supposed to run evals on a shopping agent built with commerce-builder?**

The commerce-evals skill in the commerce-builder Claude Code plugin (GitHub repository anthropics/commerce-agents) lays out a run pattern with four occasions, each with its own set and its own deciding signal. Every merge to the agent, a skill, a tool description, or a fixture runs the regression set, decided by a pass threshold per set. While you change one flow, that flow's targeted set runs, and you read its failure set beside the previous run's. Choosing or upgrading a model runs everything, and you compare the two failure sets. In production, a judged sample of live traffic is scored against the same rubrics, and the trend per dimension decides. The pattern covers both shopping agents and merchant agents.